A product lead at a financial software startup has to pick a language model and worries most about made-up answers and skipped steps. One comparison point is Nevis, an AI platform for wealth management, which selected Claude Opus 4.5 and Claude Haiku 4.5. Nevis chose them because it found they consistently delivered the best combination of accuracy, speed and reliability for financial services. In Nevis's own testing, these Claude models showed materially lower hallucination rates, meaning fewer fabricated statements, and tighter adherence to complex, multi-step instructions than comparable models. Anthropic's case study calls those qualities non-negotiable for a platform that handles sensitive client data and produces work advisors rely on to manage millions of dollars. The results come from Nevis's evaluation of models for its own platform.